# Worked example: a supply-demand curve in Solvely

Solvely.ai's learning platform includes interactive learning visualizations, which are dynamic versions of abstract concepts that Claude Sonnet generates in real time. Anthropic's case study on Solvely uses supply-demand curves as its example. The sequence below follows that example.

1. **The concept is abstract.** In a static textbook, supply and demand curves stay fixed on the page.
2. **Claude Sonnet generates a visualization.** Solvely built this feature on Claude's coding abilities. Speed was important here: with Claude Sonnet 3.7, generation time dropped from minutes to seconds, which the case study describes as critical for holding the attention of Solvely's young users.
3. **The student changes an input value.** Variables in the visualization can be manipulated directly.
4. **The curves shift.** The student sees the effect of the change, an experience the case study calls more effective than a static textbook.

What follows, according to co-founder Richard Zhang, shows up in both learning and business terms. On learning, he relayed user reports: concepts that normally need three to five days of textbook study are grasped "instantly" with the interactive features powered by Claude Sonnet. On the business side, he said people who interact with visualizations spend more time on the platform and "feel empowered to learn anything." In his account this leads them to ask more questions and seek additional support, which drives engagement and retention.